`claudeAiImport` is the managed-configuration setting that turns on export and import in Claude Desktop on third-party (3P), which let a user move data to a new device through a zip file. Both capabilities are off by default. An administrator should first review what can leave and enter a device, then set `claudeAiImport` to this value:

```json
{"enabled": true, "exportEnabled": true}
```

Any fields already set in `claudeAiImport` are included along with these two.